Call Control is a group of three Zoom Contact Center API endpoints in the granular OAuth scopes reference of the Zoom plugin, found in Anthropic's knowledge-work-plugins repository. Each endpoint has a scope with its own action and resource:

| Endpoint | Scope |
|---|---|
| Command control of a user | `contact_center:write:user_control:admin` |
| List user's devices | `contact_center:read:user_device:admin` |
| Control an engagement's recording | `contact_center:update:engagement_recording_control:admin` |

The three resources are `user_control`, `user_device` and `engagement_recording_control`.